**Q: In the Anthropic Python SDK, the only way to tell API failures apart is to parse the exception text, right? That's what our old code does.**

That changed in version 2.5.0 of the Anthropic Python SDK, released on 2026-11-04. It added error classes for HTTP statuses and for API error codes, and it added three attributes to the `APIStatusError` exception: `error_code`, `details` and `api_message`. On 2.5.0 or later, your handler can read them directly:

```python
except APIStatusError as err:
    print(err.error_code, err.details, err.api_message)
```

The same release also added error details types and new error type values. If your project is pinned below 2.5.0, upgrade before writing code against these attributes.